Museum kiosks keep their exhibit captions on a locked partition, and staff unlock it only for updates. When a curator forgets and asks Claude to correct a date, the operating system refuses the write, and the developer's Python service swallows the exception without telling anyone.

The service runs Claude Platform's text editor tool (`str_replace_based_edit_tool`, type `text_editor_20250728` for Claude 4 and later models) for `claude-sonnet-5-5`. Because the tool executes in the developer's environment, the service is what sees the refusal. Permission issues with creating, reading or modifying files should go back to Claude as a `tool_result`, the reply to its tool call, marked `"is_error": true`:

```json
{
  "role": "user",
  "content": [
    {
      "type": "tool_result",
      "tool_use_id": "toolu_01A09q90qw90lq917835lq9",
      "content": "Error: Permission denied. Cannot write to file.",
      "is_error": true
    }
  ]
}
```

This wording suits a refused write; a refused read gets its own appropriate message.